**Paging through a Managed Agents session's events**

To continue where an earlier response stopped while listing a Managed Agents session's events, a client takes the `next_page` value from that earlier response and sends it back with the following request. That value is an opaque cursor rather than a page number, and the query parameter that carries it is `page`. The highest value accepted for `limit`, an int32 number, is 1000. Both parameters are optional and belong to the Claude API's beta List Events endpoint, `GET /v1/sessions/{session_id}/events`.